**Bucket status decides the outcome of an External Storage delete**

The status of a customer-owned Amazon S3 bucket in Enterprise Frontier Safeguards (EFS, in beta) determines how the Admin API answers a request to delete its External Storage, meaning Anthropic's record of the bucket.

| Status | Result of the delete |
| --- | --- |
| `pending_configuration` | Deleted at once |
| `available` | Deleted at once |
| `active` | Refused |
| `draining` | First call returns a 400 error with `external_storage_in_use` |